`memory_versions.list` and `memory_versions.retrieve` work as a pair in the Python SDK for Claude Managed Agents memory stores (public beta). The first, given `memory_id=mem.id`, reports the versions of one memory, each an immutable snapshot of that text file taken at a mutation. The second fetches a chosen version by ID, and its `content` attribute holds the text as it stood then.

```python
for v in client.beta.memory_stores.memory_versions.list(store.id, memory_id=mem.id):
    print(f"{v.id}: {v.operation}")

version = client.beta.memory_stores.memory_versions.retrieve(
    version_id, memory_store_id=store.id
)
print(version.content)
```